Zoom's revoke endpoint, `https://zoom.us/oauth/revoke`, revokes an access token. The zoom-oauth skill in the partner-built Zoom plugin for Claude says that it works for all authorization types. The token goes in the `token` query parameter, and the app authenticates with its Base64-encoded Client ID and Client Secret:

```bash
POST https://zoom.us/oauth/revoke?token={ACCESS_TOKEN}

Headers:
Authorization: Basic {Base64(ClientID:ClientSecret)}
```

The response is `{"status": "success"}`.